Unless an exception applies, the text sent to Claude and the text Claude sends back do not outlive the API response. The exceptions are a model's own applicable data retention requirements, a need to comply with law, and a need to combat misuse. This is the rule for prompts and responses in Claude API requests that use strict tool use, where `strict: true` on a tool makes Claude's inputs conform to its JSON Schema.